When a TRES Finance user wants the fullest reconciliation available, the tres-report-advisor skill in the TRES Finance plugin for Claude Code points to a report with 5 check layers: Ledger Reconciliation, API type `RECONCILIATION_LEDGER`, in the Reconciliation Reports category. The skill's catalog recommends reading its Summary tab first and opening the deeper tabs only when a check fails. For someone who wants nothing more than a simple roll-forward, the same catalog names Asset Roll Forward as the lighter choice.